Consistent handling of edited histories across Claude Haiku 5.5 and Claude Fable 5.2 came from choosing a mode explicitly. When earlier content changed ahead of a `thinking` block, each model either rejected the request with a 400 or discarded the affected blocks as `prefix_binding_mismatch`, and the requested mode decided which. The 400 followed `"error"` and the discard followed `"drop_block"`, the two values of `prefix_mismatch_behavior`. Those results were observed on 2026-10-14 for Claude Haiku 5.5 and on 2026-11-25, on the Claude API, for Claude Fable 5.2.